The Anthropic Economic Index shows patterns of AI adoption across hundreds of occupations. Its job explorer lets a person look up a target occupation and see whether people in that role use AI to augment their work, meaning they collaborate with AI as a thinking partner, or to automate tasks, meaning they delegate routine work entirely. Claude Academy suggests exploring target roles there and then asking Claude which skills will matter most as AI changes the field.